**Migration guide: from a bash spawn script to Python for Claude Managed Agents sandboxes**

Suppose your host runs `ant beta:worker poll --on-work ./spawn.sh` to start one self-hosted sandbox per Claude Managed Agents (beta) session, and you want your own Python code to claim the work. The SDK poller does this: `work.poller()` polls the environment's queue and yields each claimed session, and you launch the sandbox. TypeScript offers `new WorkPoller()` and Go offers `environments.NewWorkPoller()`.

**What changes.** The script pulled the session's secret from the `secret` field of the JSON on standard input and passed it on as `ANTHROPIC_WORK_SECRET`. In Python, each item is a `BetaSelfHostedWork` object from `anthropic.types.beta.environments`:

| Sandbox variable | Python value |
| --- | --- |
| `ANTHROPIC_WORK_ID` | `work.id` |
| `ANTHROPIC_SESSION_ID` | `work.data.id` |
| `ANTHROPIC_WORK_SECRET` | `work.secret or ""` |

Also forward `ANTHROPIC_ENVIRONMENT_ID`, plus `ANTHROPIC_BASE_URL` when the host sets it.

**The new loop.** Here `launch_container` is your function that starts a sandbox with those variables.

```python
async def main() -> None:
    environment_key = os.environ["ANTHROPIC_ENVIRONMENT_KEY"]
    environment_id = os.environ["ANTHROPIC_ENVIRONMENT_ID"]
    async with AsyncAnthropic(auth_token=environment_key) as client:
        async for work in client.beta.environments.work.poller(
            environment_id=environment_id,
            environment_key=environment_key,
            auto_stop=False,
        ):
            await launch_container(work)
```

Set `auto_stop=False`, because the stop call belongs to the sandbox you launch.

**What stays the same.** `ANTHROPIC_ENVIRONMENT_KEY` remains on the host. That key opens every session in the environment, and an agent's commands can read the environment variables of the worker, the process that runs the session in the sandbox. The worker authenticates with the work item's secret instead, which goes only to the sandbox serving that session. Your API key stays out of the sandbox as well.